# Turning Grader Output into a Score

A grader is the function that converts a model's output into a score, whether by exact match, unit test or another language model. The eval health audit checklist (`references/audit.md`) in the eval-audit-and-sweep skill, part of the "Picking the Right Model" workshop in Anthropic's cwc-workshops GitHub repository, contains several checks on how that score is built.

The first concerns granularity. When a grader assesses independent properties, such as whether an answer is correct, well-formatted and concise, the checklist wants each one scored as its own binary check instead of blended into one number, preferably through a separate independent LLM call per property. Separate checks reproduce better, calibrate more easily and explain failures: {correct: yes, formatted: no, concise: yes} says much more than 0.6.

The second concerns aggregation, the rule that rolls per-item scores into a headline number. Averaging is the right default when the question is typical-case quality. Safety violations, data deletion and irreversible actions are rare or high-stakes, and for these a fail-on-any-occurrence or worst-case aggregate often reflects what matters better than a mean that many easy cases have diluted.

Weights are the third concern. A grader may award partial credit or penalise extra steps, wrong tool calls or slow completion, and those weights must not make a degenerate policy optimal. Should the penalties for trying and stumbling exceed the reward for eventual success, the best-scoring strategy is to "do nothing".

Finally, the grader has to survive the longest output a model might produce without truncating, timing out or crashing. Silent clipping mis-scores answers that are long but correct. A crash belongs in the record as an infrastructure failure and should not be counted against the model.